**One of my tools sometimes returns in a second and sometimes takes six minutes. Do I have to commit to it being async or not?**

No. Async tools on the Claude API have no marker in the tool definition; a custom tool call becomes async only when your application answers it with a running result (`"status": "running"`), and you decide that call by call.

For an unpredictable tool like yours, give it a few seconds and send a running result only if it hasn't finished by then. Two other approaches work as well. A consistently slow tool can get a running result on every call. Or you can add an input of your own, for example `run_in_background`, and let Claude choose. All of these need a model that supports async tools.